`tool_changes` can, in rare cases, be missing from a compaction response even though the messages it summarized added or removed tools. The model then goes back to the tools in the `tools` param, and the Anthropic Python SDK tool runner doesn't detect it. This concerns runs that change tools under the `inline-tools-2026-09-15` beta and also compact, that is, replace earlier messages with a summary. If you need the change restored, call `add_tools()` or `remove_tools()` again after that compaction.